A portfolio manager at a drug developer has a long forecast report and asks how many of its statements will be pulled out for checking, and which come first when there are too many. In the Clinical Trial Forecast skill from Anthropic's anthropics/life-sciences repository, the claim-extraction prompt settles both points in one line: "Up to MAX_CLAIMS claims, most decision-relevant first."

MAX_CLAIMS is a ceiling, and the prompt does not write a number for it. It is the number given in the brief for the claims step. The ordering rule tells Claude to rank claims by how much they matter to the decision, so the list opens with the most decision-relevant statements and holds no more entries than the brief allows.